The new spending widget at a property listings company says one developer's Claude Code usage cost $113 in a day, and the team lead asks what went wrong. The widget prints the returned number with a dollar sign in front.

The figure is a hundred times too high because of a unit mistake. In the Claude Code Analytics API, every entry of a record's `model_breakdown` array, which lists usage per Claude model, has an `estimated_cost` object. Its `amount` is in US cents, so 113 is $1.13. Its `currency` is always `USD`, and that code names the currency without making the amount dollars.

The fix in Python, with `record` as one item from the response's `data` array:

```python
cents = sum(m["estimated_cost"]["amount"] for m in record["model_breakdown"])
print(f"Estimated cost: ${cents / 100:.2f}")
```

The widget's label should also say "estimated", since the value is an estimate.